Whether a Claude artifact may call Claude is controlled differently depending on its age. A new artifact requests your permission the first time it wants to use Claude. For a legacy artifact, one created in a chat before September 16, 2026, you can switch the capability off under Settings > Capabilities. The setting is named AI-powered artifacts, or "Artifacts that use Claude" if you have the updated Settings layout.